**Q: I assume Claude for Google Workspace can only ever touch the one file I open it in. Correct?**

Not entirely. Claude for Google Workspace (beta) can read the file you open it in, including any text, cells or slides you have selected. It can also read connectors, which pull context from other tools, when your organization has enabled them. Spreadsheets are the important addition: with Google's Sheets permission, Claude can also read, change and delete any spreadsheet you can open. The outer limit is your existing Google sharing permissions. Claude's access matches them, so it only reaches what you already can.